The boolean `is_remote` is one of the dimensions, the descriptive fields, on each Claude Code Analytics API record. A value of `true` means the usage came from remote Claude Code sessions, and `false` means it came from local sessions. Because a record covers one combination of dimension values, a user or API key active both ways on a given day gets separate records for each. A record of local usage includes:

```json
"is_remote": false
```